Kwame inherits a script that fetches his Claude Enterprise organization's Plugins, and it sends a beta header he has never seen. He wonders whether he can remove it while tidying up.

He can. On List Plugins (`GET /v1/organizations/plugins`) in the Claude API, the header `anthropic-beta: ce-plugins-2026-09-01` is accepted but not required. The one rule to respect is that a request without that beta header must send the `anthropic-version` header. If Kwame deletes the beta line, he has to make sure a version line is there:

```bash
curl https://api.anthropic.com/v1/organizations/plugins \
    -H 'anthropic-version: 2026-10-21' \
    -H "Authorization: Bearer $ANTHROPIC_API_KEY"
```

Leaving the beta header in place also works. In either form, the Plugins API serves Claude Enterprise organizations only, not Claude Platform (Claude Console) organizations or those with HIPAA readiness enabled.